# The three stages of a Message Batches API job

The Message Batches API handles work in three stages. First, the system builds a new Message Batch out of the Claude Messages requests that the developer submitted. Second, it processes that batch asynchronously and treats every request in it as independent of the others. Third, the developer polls for the batch's status and, once processing has ended for all of the requests, retrieves the results.